The Compliance Access Key that an organization already has is the credential for retrieving Claude Tag session transcripts through the Compliance API. It is used with the `read:compliance_user_data` scope. Anthropic's November 3, 2026 announcement says there is "nothing else to turn on." The transcripts cover Claude Tag sessions started in Slack, and the capability is in beta for Claude Enterprise organizations.